HireOtto Marketing Skills appears in the Claude marketplace under two categories, Marketing and APIs. Its developer tier is Verified. On the marketplace, that label is given to plugins from developers whose identity Anthropic has verified, and for this plugin the developer is HireOtto.